Ingrid looks after the network at a shipping firm whose staff use Claude Desktop on third-party (3P), connected through the company's LLM gateway. On Monday, people report that their sessions won't connect, and the screenshots all show `Unable to connect to API (INVALID_PURPOSE)`.

The message points at the chain of TLS certificates behind the gateway's address. One certificate in that chain isn't valid for its purpose. There are two possible causes: a root or intermediate certificate isn't marked as a certificate authority, or a certificate's extended key usage leaves out server authentication. Ingrid checks the root and intermediate certificates for both. To see which certificates the gateway sends, she runs this on a machine that connects to it directly, with her own host name:

```bash
openssl s_client -connect llm-gateway.example.corp:443 -servername llm-gateway.example.corp -showcerts </dev/null
```